**Our admin hasn't made the Marketing plugin available, so I assume I can't build a competitor comparison in Claude Cowork yet. Right?**

You don't have to wait. The Marketing plugin and its `/competitive-brief` skill are only a starting point. If your admin manages plugins and this one isn't available yet, skip it and give Claude an ordinary prompt along with your files:

```text
Here's the competitor's site, pricing page, and recent announcements, plus our positioning doc. Build a structured comparison: where we win, where they win, and where it's a draw. Output a PowerPoint deck for sales and an Excel workbook with the feature-by-feature matrix.
```

That prompt works in Claude Cowork with no plugin installed.